A developer building a desktop assistant shows users a menu of things they can watch. One server describes an event type whose header annotation is invalid, and he considers keeping it in the menu and skipping the bad header. The MCP Events extension (SEP-3415, created 2026-10-05, status Final) rules that out for clients on Streamable HTTP.

The annotation is `x-mcp-header`, which marks an `inputSchema` property to be sent as an `Mcp-Param-{Name}` header. Its values on event types must meet the same constraints that the Streamable HTTP transport sets for tool parameters. When an event type's annotations violate them, the client MUST exclude that event type from the result of `events/list` and SHOULD log a warning.

So the assistant drops the entry from its menu and writes a warning to its log, where the reason for the omission can be found.